`inferenceTokenWindowPeriod`, `defaultModel`, `usageLimitRequestUrl` and `organizationHelpContact` are Claude Desktop MDM (mobile device management) keys that arrived in v20.24353.0 (2027-01-05). The first is an enum for when the token cap resets, `hours` or `monthly`. The second is a string for the default model. The third is a string holding the usage request link, and the fourth is an object for the internal help contact. Their JSON equivalents are:

```json
{
  "tokenLimits": { "windowPeriod": "<hours|monthly>" },
  "models": { "defaultModel": "<string>" },
  "appearance": {
    "usageLimitRequestUrl": "<string>",
    "helpContact": {
      "name": "<string>",
      "email": "<string>"
    }
  }
}
```